**Troubleshooting: refresh settings for MCP OAuth vault credentials in Java**

These entries concern vault credentials in Claude Managed Agents (beta) with the Anthropic Java SDK. A vault stores credentials for MCP servers, and the refresh settings are the part of an OAuth credential that holds the refresh token and related values.

**An import such as `CredentialCreateParams` cannot be found.** Check the package. `CredentialCreateParams`, `CredentialUpdateParams`, `BetaManagedAgentsMcpOAuthCreateParams`, `BetaManagedAgentsMcpOAuthRefreshParams`, `BetaManagedAgentsMcpOAuthUpdateParams` and `BetaManagedAgentsMcpOAuthRefreshUpdateParams` all belong to `com.anthropic.models.beta.vaults.credentials`, one level below the package of `VaultCreateParams`.

**It is unclear how to list two scopes or pass the client secret.** Write the scopes as one string separated by spaces. The secret is the argument to `clientSecretPostTokenEndpointAuth`. The finished object goes to `.refresh(...)` at credential creation:

```java
var refresh = BetaManagedAgentsMcpOAuthRefreshParams.builder()
    .tokenEndpoint("https://slack.com/api/oauth.v2.access")
    .clientId("1234567890.0987654321")
    .scope("channels:read chat:write")
    .refreshToken("xoxe-1-...")
    .clientSecretPostTokenEndpointAuth("abc123...")
    .build();
```

**Rotation code reuses the creation builders.** Switch to the update counterparts. `BetaManagedAgentsMcpOAuthUpdateParams` carries the new access token and expiry, and `BetaManagedAgentsMcpOAuthRefreshUpdateParams` carries the new refresh token:

```java
var auth = BetaManagedAgentsMcpOAuthUpdateParams.builder()
    .accessToken("xoxp-new-...")
    .expiresAt(OffsetDateTime.parse("2026-05-15T00:00:00Z"))
    .refresh(BetaManagedAgentsMcpOAuthRefreshUpdateParams.builder()
        .refreshToken("xoxe-1-new-...")
        .build())
    .build();
```

Pass `auth` to `.auth(...)` on `CredentialUpdateParams`.

**The expiry is held as text.** Convert it with `OffsetDateTime.parse(...)` from `java.time`, as shown above. Both the create builder and the update builder take an `OffsetDateTime` for `expiresAt`.